How many alerts drew any human response, whether an ack, a reply or an action, is reported in an oncall handoff as the intake figure; the rest are described as having "fired into silence." Ahead of it come the counts of pages, high-urgency pages and distinct monitors set against the previous window, and a division into business hours and off-hours (nights and weekends, using the team's workday in channel-local time). These numbers begin the Alerts and pages section of the `oncall-handoff` template, which Anthropic publishes in its claude-tag-oncall plugin.